**The Gateway base URL in Claude Desktop's prompt isn't on our Claude for Government host. Allow it and fix things later?**

Don't click **Allow**. The **Gateway base URL** in the **Apply settings from your organization?** window is where Claude Desktop would send model inference, and it should be on your agency's Claude for Government host. Fix the bootstrap address instead. Open the configuration window again from the **Developer** menu, go to **Source**, and correct **Bootstrap config URL**. Then click **Apply Changes** followed by **Save & Restart**, which relaunches the app with the corrected address. If the **Developer** menu is gone, re-enable it through **Help** > **Troubleshooting** > **Enable Developer Mode**.